A string such as `marketplace_01HxQ3v9KpZ2mTn8RwLc4Ys7` is recognizable by its `marketplace_` prefix as the identifier of a plugin marketplace, a place where an organization's or a member's Plugins live. In the Claude API, a Claude Enterprise organization finds these values by calling List Plugin Marketplaces and reading the `id` field of each item under `data`. That endpoint sits in the Plugins API, which cannot be used by Claude Platform (Claude Console) organizations or by organizations with HIPAA readiness enabled.